**Do live previews include tool calls and subagent output?**

*I'm building a dashboard on Claude Managed Agents and would love to show everything appearing bit by bit: the agent's words, its tool calls, results from MCP servers, plus whatever the subagents are saying. Can one connection with previews enabled do all that?*

It can't. Event deltas, the beta feature for incremental previews, have two limits here. First, they carry assistant text only: tool use, tool results and MCP results are never previewed. Second, a connection previews just the thread it is reading. The session-level stream previews the primary thread, and a child thread's previews are never cross-posted to it. To watch a subagent's text as it is generated, open that subagent's own stream at `GET /v1/sessions/{session_id}/threads/{thread_id}/stream` and add `event_deltas[]` to that request.